**Troubleshooting: Claude Cowork virtualization on arm64 Linux**

*Applies to:* Claude Cowork, the paid-plan feature (Pro, Max, Ultra, Team, Enterprise) for multi-step tasks in Claude Desktop on Linux (beta), on an arm64 computer where Claude should run commands locally.

**Cowork says virtualization isn't available.** Cowork relies on hardware virtualization, called KVM. A computer that shows this message may still support KVM, because most computers do and the feature is sometimes switched off in firmware. Open the BIOS or UEFI settings, turn virtualization on, and restart the machine.

**Your user lacks permission to use virtualization.** Enabling the hardware feature is separate from being allowed to use it. Permission comes from belonging to the KVM group, so add your account to it:

```bash
sudo usermod -aG kvm $USER
```

The step has a second half: log out, then log back in.

**The packages are missing or belong to the wrong architecture.** A machine where the .deb file was installed directly needs QEMU and its supporting packages added by hand. The list for x64 computers, `qemu-system-x86 ovmf virtiofsd`, is the wrong one for arm64. Install the arm64 set instead:

```bash
sudo apt install qemu-system-arm qemu-efi-aarch64 virtiofsd
```

Only `virtiofsd` appears in both lists. The other two package names on arm64 are `qemu-system-arm` and `qemu-efi-aarch64`.